**Ghost accounts after an Entra ID email mismatch**

Ghost accounts are the accounts originally provisioned in a Claude organization with the wrong email. They may still exist after a Microsoft Entra ID SSO/SCIM mismatch is fixed, occupying seats that can never be used. If they fill all contracted seats, new logins fail with an out-of-seats error despite the corrected mapping. Contact Claude Support to deprovision them; afterward, people with the corrected email may need to be re-invited or re-provisioned. This applies to Enterprise plans and Console organizations using SCIM provisioning.